**Questions and answers on the k12-teacher-skills rubric format**

*What are these rubrics, and who wrote them?*
They are evaluation rubrics kept in the `evals` directory of the GitHub repository anthropics/k12-teacher-skills. Anthropic and Learning Commons built them together, citing a shared commitment to transparent, field-grounded quality standards for AI in K-12 education. They benchmark the quality of classroom materials made by the repository's skills and of similar artifacts.

*What columns does a rubric file have?*
Each file is a CSV with six fields. `ID` uniquely identifies the criterion, as in `P1` or `R3`. `Bucket` gives its top-level category and `Criterion` its short name. `What pass requires` states the specific, scoreable condition for passing, `Notes` records rationale or design notes, and `Conditional` names any condition for applying it.

*Does an unmet condition count against the output?*
No. When `Conditional` holds a value such as `K-5` or `ELA-Gr8+` and that condition is not met, the criterion is skipped, not failed. A requirement for CGI-style number talk structures is limited to K-5 math, and a requirement for source range is checked in social studies but not in ELA.

*Is there partial credit?*
The sample system prompt that the evals README supplies for an LLM judge allows none. It defines a pass as a criterion "clearly and fully met" and a fail as "absent, incomplete, or only partially met."

*What does the judge send back?*
That same prompt demands only a valid JSON array, without preamble, markdown fences or trailing text. Each element has this form:

```
{"id": "...", "pass": true|false, "explanation": "one sentence"}
```